**Q: The Steadybit plugin for Claude ships as one single component, right?**

No, there are two. Under the heading "What's included", the Claude marketplace listing for the Steadybit plugin shows one component named `get-started` and another named `steadybit`. The second shares its name with the plugin, so the plugin and that component are easy to mix up. According to the listing, their jobs differ. `get-started` is for getting a user started with Steadybit, while `steadybit` uses the Steadybit MCP server for work such as assessing service reliability and designing and running chaos experiments.